Hooks in Claude Code execute as shell commands at fixed lifecycle events, and they apply regardless of what Claude decides to do. That makes them the right place for an instruction that must run at a specific point, such as before every commit or after each file edit. CLAUDE.md is the wrong place for such a requirement, since Claude tries to follow that file but strict compliance isn't guaranteed.